Two chores filled the backlog of a price-monitoring service for independent bookstores in September 2025. Claude needed to read distributor announcements that staff identified by link, some of them webpages and some PDFs. Claude also needed to run shell commands and edit working files, which the team had been faking through small Python snippets.

Anthropic launched a beta tool for each chore that month. The web fetch tool, released in beta on September 10, 2025, let Claude retrieve full content from specified webpages and PDF documents, which covered the announcements. Version 2 of the code execution tool, released in beta on September 2, 2025, replaced the original Python-only tool with Bash command execution and direct file manipulation, which covered the shell and file work. The team planned one tool per chore and noted that both carried beta status at launch.